**New to Claude here. How much can I send Claude Sonnet 5 at once, how long can its reply be, and can I include screenshots?**

Claude Sonnet 5 has a context window of 1M tokens, which leaves room for very large prompts. A single response can run up to 128K tokens when you call the model through the synchronous Messages API. Screenshots are fine as input, since Claude Sonnet 5 accepts both text and images. What comes back is text only, so the model can describe or discuss an image you send, but its reply won't be an image.